The reference flow of the Zoom plugin's iOS Meeting SDK architecture guide attaches one concern to each of its four stages. The iOS UI is paired with user intents, and the Meeting Coordinator with a local state store. The Backend Sign Service carries role/token policy, while the Meeting SDK is matched with SDK delegates/events. The Zoom plugin is a partner-built Claude plugin in Anthropic's knowledge-work-plugins repository.